Kwame, treasurer of an amateur football league, wants a detail table under his charts. Club names should appear as written, while the money column should read like "$4.2K".

The build-dashboard skill, found in the data plugin of Anthropic's anthropics/knowledge-work-plugins repository, builds such tables with `renderTable(containerId, data, columns)`. Every entry in `columns` has a `field` naming the row property, a `label` for the header and an optional `format`. A column with a `format` sends its cells through the skill's `formatValue` helper, which handles `'currency'`, `'percent'` and `'number'`. A column without one shows the raw value.

```javascript
const value = col.format ? formatValue(row[col.field], col.format) : row[col.field];
html += `<td>${value}</td>`;
```

The function assembles an HTML table with the class `data-table` and writes it into the container's `innerHTML`. Kwame gives the money column the format `'currency'` and leaves the club column without a format.